Before reorganizing her home folder, a researcher named Fatima made a safety copy of one project directory inside `~/.claude/projects` and left it next to the original. The next time she tried to continue a conversation with `claude --resume <session-id>`, Claude Code replied:

```text
No conversation found with session ID: <session-id>
```

She could see the transcript on disk, twice in fact, so the message looked wrong. The duplicate is the cause. Copying a project directory under `~/.claude/projects` can leave two transcripts, the saved records of a session, carrying the same session ID. Claude Code doesn't arbitrarily pick one of the copies to resume. It reports this message and exits with code 1, just as it does for a mistyped ID or a deleted transcript.